Having inherited a service that nobody documented, a solutions architect named Rafael needs to learn how logins flow through it and what happens when a part breaks. The Opsera DevSecOps plugin, listed in the Claude plugin marketplace, has a command for this kind of question:

```
/architecture-analyze
```

The command performs a risk-focused review of the system's design. It examines auth routes, meaning the paths by which users are authenticated and authorized, and failure modes, meaning the ways the system can go wrong. It also generates quantified architecture diagrams. Per the plugin's listing, the findings come with severity ratings and remediation steps. Rafael needs an Opsera account to run it, and a free trial is available.